**Searching a feed response for a schema version**

No field on an Activity Feed event says whether its transparency log entry was written under `0x01` or `0x02`, and proof responses are equally silent. This gap does not block verification of Access Transparency events in the beta log of the Claude Compliance API. A verifier rebuilds the entry under every version that is eligible for the event and treats a match on any of them as a pass. A developer who still wants to see the version has to read the entry's own bytes, which are served in an entry bundle.